**Q: Our finance and infrastructure people want to keep everything inside AWS tooling. My understanding is that Claude Platform on AWS uses our AWS logins and lands on our AWS bill. Is that right?**

That's correct. Customers of Claude Platform on AWS, Anthropic's offering of the full Claude Platform through AWS, authenticate with AWS IAM and pay on a single AWS invoice. That invoice counts toward their existing AWS commitments. Auditing also uses an AWS service: CloudTrail.

So the three jobs map to AWS like this: IAM for authentication, CloudTrail for auditing, and one AWS invoice for payment. The service behind them runs on infrastructure that Anthropic manages.